**I've already got skills and connectors set up with Claude. Am I right that I can use them from the Chrome side panel too?**

Yes. Anthropic announced that the side panel of Claude in Chrome now runs as a Claude Cowork session, and that your skills and connectors "come along into the browser." Conversations you hold in the side panel can therefore use the skills and connectors you have. This applies to the new Cowork-based panel, which at announcement was available on the Ultra, Max, and Team plans and was rolling out to Pro. On an Enterprise plan, Claude in Chrome starts turned off, so an admin has to switch it on first.